An inbox that fills all day with order questions and exchange requests needs a classifier that responds fast and keeps spending down. Labeling each message is a simple request, so it does not call for a high effort setting. On the Claude API, the match for this workload is the fastest and most cost-effective current model, Claude Haiku 5.5, requested as `claude-haiku-5-5` with effort set to `low`. A larger Sonnet model remains an option when the tickets demand deep expertise, many intent categories or complex reasoning.